# Design note: budgeting Claude Tag on an invoiced Enterprise plan

**Cost location.** Claude Tag's work in Slack channels and group DMs is an organization-level cost. It is drawn from the usage balance and not from seats, and people without a Claude seat can work with Claude in channels. The control is the spend limit, a cap on how much of the balance Claude Tag may use each month.

**Decision: set a limit even though it's optional.** An invoiced Enterprise plan doesn't require a spend limit, though one is recommended. Until it exists, usage is added to the invoice with no upper bound. A limit caps exposure while the pilot runs.

**Sizing.** No per-task cost guidance is published. The first month's limit should be an amount the organization is comfortable with, revised after watching the per-channel breakdown on the usage page, `claude.ai/admin-settings/usage/claude-tag`. Usage covered by a promotional credit appears there as $0.00. In that situation, track the **List price** column in the **Spend by channel** table at `claude.ai/analytics/claude-tag`.

**Price basis.** The price at which usage counts against the limit depends on the date. Before January 1, 2027 (UTC), spend limits count usage at list price. From that date, most organizations' limits count usage after any negotiated discount. A usage page that says it shows "list-price spend" means that the limits count list price, and the discount is still applied on the invoice.

**Exception.** The setup steps don't apply to an organization billed through a reseller. Its usage is funded through the reseller, and the usage page isn't available to it.